The maintainer of a family-history research helper on the Claude API tested three speed changes one by one against the unchanged setup and kept them all. Her draft summary splits the total saving into three slices that sum neatly to 100%.

Those slices were never observed. When each latency change was measured alone, a kept change's contribution is reported as its own measured ratio, with a label saying that it was measured alone. The line for caching the long instructions gives the ratio from its solo comparison plus that label, and the other two lines do likewise.

The label matters because effects don't simply add, so solo ratios won't reliably combine into the joint result. A different rule applies after a search over configurations, where a contribution is how the result moves when that single change is removed.